**I've hand-written JSON schemas for Claude tools before. If I switch to the Java SDK's tool runner, what schema does it produce from my class, and do I have to turn on strict mode myself?**

You don't need to set it. The Java SDK's tool runner (beta), which executes tool calls automatically, builds the schema from the annotated fields of the input class and marks the tool `"strict": true` for strict tool use. Take this class:

```java
@JsonClassDescription("Add two numbers together")
static class CalculateSum {
    @JsonPropertyDescription("First number")
    public double a;

    @JsonPropertyDescription("Second number")
    public double b;
}
```

It produces this definition:

```json
{
  "name": "calculate_sum",
  "description": "Add two numbers together",
  "input_schema": {
    "type": "object",
    "properties": {
      "a": { "description": "First number", "type": "number" },
      "b": { "description": "Second number", "type": "number" }
    },
    "required": ["a", "b"],
    "additionalProperties": false
  },
  "strict": true
}
```

Both `double` fields map to `"type": "number"` and appear in `required`, and `additionalProperties` is `false`.